**Worked example: a three-turn chat that changes models after a refusal**

A programming tutor built on the Claude API with the Anthropic Python SDK sends each turn to Claude Opus 5.5 in fast mode, with `speed="fast"`. Suppose the second turn is declined. A declined request is called a refusal, and this application recovers from it with its own code.

*Turn 2, first attempt.* The application inspects the response and finds that the request was refused.

*Turn 2, second attempt.* It sends the request again, this time to a second model, Claude Opus 4.8. Swapping the model name may be only part of the work, because a request can need other changes when a different model takes it over. Anthropic documents those changes in its fallback models reference. One adjustment concerns speed: deleting `speed` makes the retry run at standard speed, and the field should be kept only where you have fast mode on the fallback model, with any beta that it needs.

```python
from anthropic import Anthropic

client = Anthropic()

request = {
    "model": "claude-opus-5-5",
    "max_tokens": 1024,
    "speed": "fast",
    "messages": [{"role": "user", "content": "How do I prevent buffer overflows in C?"}],
}

# After detecting the refusal:
request["model"] = "claude-opus-4-8"
del request["speed"]
response = client.beta.messages.create(**request)
print("Served by", response.model)
```

*Turn 3.* The student asks a follow-up question. In this do-it-yourself pattern the conversation remains on the model that took over, so the tutor addresses turn 3 to `claude-opus-4-8`.

Two cloud platforms add a condition to a retry like this one. On Claude Models on Google Cloud (Google managed), leave out the `fast-mode-2026-02-01` beta, since a standard-speed request carrying it returns a 400 error. On Microsoft Foundry, where fast mode has its own model IDs, name a deployment of a different model, without `-fast`.